**Q: I exported the firewall allowlist from Claude Desktop's Setup window last autumn for the Microsoft 365 connector. Is that export still complete?**

An export from before December 8, 2026 is missing rows. For third-party (3P) deployments, Claude Desktop v18.57950.1 (2026-12-08) changed the Setup window's firewall allowlist for the built-in Microsoft 365 connector. The list gained `*.svc.ms` and your cloud's SharePoint domains, which is where file content comes from.

Export the list again from the Setup window, and add the new rows to your firewall or proxy.